**A structured output error with no validation failure (Claude Agent SDK)**

Sometimes a Claude Agent SDK run fails to return structured data even though the agent's JSON never failed validation against the schema. The agent had finished its output, the output was then withdrawn mid-stream, and no later retry supplied a replacement. The cause is a model fallback retracting the completed output. Such a run is reported with `error_max_structured_output_retries` as the result message's `subtype`, identical to a run that failed validation, so seeing that subtype is not proof that the JSON Schema needs fixing.